**Q: My AI-built form seems to work, but when I click submit nothing visible happens, and failures just show "Error". Does Claude Academy's UX lesson have a name for this problem?**

It falls under Feedback & Error Handling, one of four criteria in the lesson "Discernment for user experience" from the course "AI Fluency for Builders". The criterion asks two things of an AI-built interface: does it acknowledge user actions, and does it explain what to do when something goes wrong? Your form misses both. A silent submit button does not acknowledge the action, and a bare "Error" message does not tell the user what to do next. The lesson teaches builders to apply feedback patterns when specifying what AI should build.